**Why channel guidance adds to workspace guidance in Claude Tag**

Text written for Claude on a Slack channel does not replace text written at a broader settings level, such as the workspace. Claude Tag joins the text from every level that has some, beginning with the broadest. A value may run to 8,192 characters once white space at either end is trimmed, and sending blank text or null clears it. The setting that behaves this way is `instructions`, available in the Claude API's beta Set Up Slack Channel request.

```json
{
  "slack": {"channel_id": "C0456EFGH", "workspace_id": "T0123ABCD"},
  "settings": {"instructions": null}
}
```